**Choosing an approach with Anthropic's docx skill: a decision guide**

The docx skill, stored at `skills/docx/SKILL.md` in Anthropic's `anthropics/skills` GitHub repository, gives Claude instructions for working with Word documents (`.docx`) and Word templates (`.dotx`).

*Does the request belong to this skill?* It does when the user wants to create, read, edit or manipulate a Word file, including work with tables of contents, headings, page numbers, letterheads, images, find-and-replace, tracked changes or comments. The skill's description rules it out for PDFs, spreadsheets, Google Docs and general coding tasks unrelated to document generation.

*What kind of task is it?* A `.docx` is a ZIP archive of XML files, and the skill picks one of three routes.

1. **Reading.** Run `pandoc -t markdown file.docx`.
2. **Creating.** Write a script against the `docx` npm package, also called docx-js. The skill says the package is preinstalled, so the script should call `require('docx')` straight away. `npm install docx` is a fallback for the case where that require fails.
3. **Editing.** Since docx-js cannot open existing files, the archive is unpacked, `word/document.xml` is changed, and the folder is zipped again.

*If editing, what format did the file arrive in?* A legacy `.doc` file has to be converted before anything else (script paths are relative to the skill's directory):

```bash
python scripts/office/soffice.py --headless --convert-to docx file.doc
```

For the unpacking step the skill uses Python's `zipfile.ZipFile(...).extractall('unpacked')` and avoids `unzip`, because `unzip` restores symlinks and a docx from an external party is untrusted. Claude then runs `scripts/merge_runs.py`, edits the XML in place with no reformatting or pretty-printing, and rebuilds the archive from inside the folder with `zip -XrDy ../out.docx .`.